**Four misconceptions about tools in the Claude API**

**"Tools are classified by who designed them."** The primary distinction on Claude Platform is where the code executes. Client tools execute in your application. Server tools execute on Anthropic's infrastructure.

**"Anything that Anthropic supplies is a server tool."** `bash` and `text_editor` show otherwise. Anthropic defines their schemas, yet they count as client tools alongside the functions that you define yourself. When Claude calls one of them, your application is what performs the operation.

**"Every tool needs an `input_schema` and a second request."** That pattern belongs to functions that you define. The web search server tool needs only a `type` and a `name`, as in this Python SDK request to `claude-opus-5-6`:

```python
import anthropic

client = anthropic.Anthropic()
response = client.messages.create(
    model="claude-opus-5-6",
    max_tokens=4096,
    tools=[{"type": "web_search_20260209", "name": "web_search"}],
    messages=[{"role": "user", "content": "What is the latest on the Mars rover?"}],
)
print(response.content)
```

Claude performs the search on Anthropic's infrastructure, and this one response already contains the cited results. Direct results are the rule for server tools, apart from the case where Claude calls one in the same group of parallel tool calls as a client tool of yours.

**"Reaching an MCP server means writing an MCP client."** The Model Context Protocol (MCP) has two paths for developers. The MCP connector on Claude Platform connects Claude to MCP servers. Building your own client is the other option, and the Model Context Protocol guide at modelcontextprotocol.io/docs/develop/build-client explains how to do it.